"Manage costs and demonstrate ROI for Claude Code on Google Cloud," a claude.com article dated October 27, 2026, offers three examples of reasonable defaults for an organization that is beginning to govern Claude Code: an org-wide spend cap, a default model, and a model allowlist. These settings are meant as a first configuration. The article advises refining them afterward by role and team as usage data comes in.